Three setups run Claude Code without its 5-minute streaming body idle timeout by default. They are the direct Anthropic API, Claude Platform on AWS, and Amazon Bedrock with `CLAUDE_ENABLE_BYTE_WATCHDOG_BEDROCK=1` in the environment. On any other provider, a streaming response that delivers no bytes for 5 minutes is aborted. This split describes what happens while `API_FORCE_IDLE_TIMEOUT` has no value; setting that variable to `0` or `1` overrides it.